**Q: I assume modernize-verify always throws garbage records at both systems. Correct?**

Not always. The Code Modernization plugin's `modernize-verify` command limits malformed records, meaning fields that break the input's own format: blanks or letters in a numeric field, a stray tab, a wrong length, a blank line. Such cases have no end, and the old system tolerates each in its own odd way.

Claude reads `analysis/$system/INTENT.md` ("What must stay true"), where `$system` is the system's name. It tries malformed records only when that file says behavior must match exactly, quirks included, or when no `INTENT.md` exists. Otherwise it keeps to valid records and adds one line to the `leftOut` list in `test-runs.json` saying malformed records were not tried and why, so a person sees where the check stops.